Tenant restrictions block personal plans and organizations that an admin hasn't allowed from signing in through the Claude for Microsoft 365 add-in. The allowed list must include the organization's own ID, shown as the "Value" under "Desktop sign-in" on the Connection page in the Enterprise Admin Console. Tenant restrictions need a proxy with TLS inspection and cover only traffic through that proxy. A member can still authorize the sign-in from a device or network that doesn't use it, such as a phone or a home network.